`ActivateAccountExternalStorage` is the permission behind **Test setup** in the Claude Console, the check that a bucket must pass before workspaces can use it for Enterprise Frontier Safeguards (beta) on Claude Platform on AWS. Its companion, `RegisterAccountExternalStorage`, permits connecting a storage destination. Both are `aws-external-anthropic` IAM actions. If you write your own policy rather than using `AnthropicFullAccess`, allow each of them on `Resource: "*"`.